**Session files and the machine that holds them**

Session files, where the Claude Agent SDK writes an agent's conversation history, are local to the machine that created them. Resuming on a different host, such as a CI worker, an ephemeral container or a serverless environment, needs an extra step: either pass a session store, which mirrors transcripts to your own backend, or move the session file to the new host. A further option skips resuming and passes the earlier results into a fresh session.